Mode 2 is the "self-updating" part of the closing-checklist skill in Anthropic's corporate-legal plugin (claude-for-legal repository). It is triggered when an upstream skill produces a finding with a pre-closing action. Three kinds of upstream output feed it. From `diligence-issue-extraction` it takes any finding flagged for a closing action: a consent, shareholder vote, board resolution, regulatory filing, release, escrow mechanic or pay-off letter. From `material-contract-schedule` it takes change-of-control provisions, anti-assignment clauses and MFN triggers surfaced during the schedule build. The third input is the output of `deal-team-summary`.